The proxy account's `~/.claude/settings.json` is read by `claude self-hosted-agent-proxy doctor`, the check for Claude Code's self-hosted Agent Proxy. On a VM behind a corporate egress proxy, when the proxy's systemd unit sets `HTTPS_PROXY` or `NO_PROXY`, set the same values under `env` in that file as well. Keep the file readable only by the proxy's account. Write the values in your own terminal and keep them off the command line, because an egress proxy URL can contain a password.